**The `ce-plugins-2026-09-01` header on Update Plugin**

`anthropic-beta: ce-plugins-2026-09-01` is a header that Update Plugin (`POST /v1/organizations/plugins/{plugin_id}`) accepts but does not require. Update Plugin is the Claude Enterprise Plugins API endpoint that changes and pins a Plugin's served version. Leaving the beta header out comes with one condition: the request must then include `anthropic-version`, for example `anthropic-version: 2026-10-21`.